Amara, a freelance web developer, keeps a sticky note of version numbers and still hesitates over which model suits each job.

Claude Code's model aliases are short names that select a model without an exact version number. She can match them to her work:

- `opus` is the recommended starting point for most coding and other complex, multi-step work.
- `sonnet` suits lighter, well-scoped tasks.
- `haiku` is the fast and efficient model for simple tasks.
- `fable` is for the hardest and longest-running tasks, and uses the Fable model for her provider.
- `best` uses the same model as `opus`.
- `default`, used with the `--model` flag or the `/model` command, reverts to the runtime default for her account.

For a long, difficult migration she can run `/model fable`, or launch with:

```bash
claude --model fable
```